**Does this Python slice guarantee that Claude's thinking in the retained messages stays valid?**

```python
KEEP_TURNS = 2
split = -2 * KEEP_TURNS
older, recent = history[:split], history[split:]
```

It doesn't guarantee it, though it gets one requirement right. This is the split for keep-tail compaction (beta, `compact-2026-09-04`), where `older` goes to the compaction request and `recent` follows the summary block word for word. When each turn is one `user` message plus its reply, four messages from the end lands between a reply and the next `user` message. For apps that send thinking blocks back on a model with preserved thinking, that position satisfies the condition on where the cut may fall. It is one condition among several, and the kept thinking remains valid only while all the conditions for kept thinking hold.